# Troubleshooting: Claude Desktop behaves differently after an update

These entries cover managed deployments of Claude Desktop that updated through the September 2026 releases.

**The Usage page lost its cost estimate.**
In a breaking change, v1.44121.1 (2026-09-02) stopped treating `inferenceModelPricingMultiplier` or `inferenceModelPricing` as enough to turn the estimate on. Both are ignored unless `inferenceModelPricingEnabled` is `true`, which leaves only token counts on the page. Add `inferenceModelPricingEnabled: true` to restore the estimate.

**Relaunch enforcement uses 24 hours where it used to use 1.**
Check whether anything sets `relaunchEnforcementHours`. Release v1.46388.1 (2026-09-04) raised the default for an unset key from 1 hour to 24 hours. It also made the key available through device management (MDM) in addition to served configuration, so either can supply a value.

**Microsoft 365 access stops when a user leaves the corporate network.**
Since v1.49585.0 (2026-09-08), the `managedMcpServers` entry with `"server": "microsoft365"` has a `continuousAccessEvaluation` value that defaults to `enabled`. The bundled connector then requests Continuous Access Evaluation-capable Microsoft Graph tokens. Where the tenant enforces a location or compliant-network Conditional Access policy, such a token is cut off within minutes when used outside that network. The same cutoff follows an administrator revoking sessions or disabling the account. Otherwise these tokens live up to about 28 hours.

**Setting `continuousAccessEvaluation` to `disabled` had no visible effect.**
The `disabled` value keeps standard one-hour tokens, but the change reaches only tokens issued after the connector's next start.